**Usage dashboard and stored replies don't add up on the Claude API**

*Our finance report sums output tokens, and I tokenized the saved answers to cross-check. The answers account for a fraction of the total. Is the usage number wrong?*

The number is most likely right, and thinking explains the gap. Thinking is the reasoning that Claude does before it answers. The output token count includes all of that reasoning, while the response carries only a summary of it or no thinking text at all. Counting visible text therefore undercounts whenever Claude thought.

Add this field to your report to split out the thinking share:

```text
usage.output_tokens_details.thinking_tokens
```

Thinking is billed as output, so hiding it with `display` set to `"omitted"` doesn't take it out of the count.